**We want AI agents to help with incident investigations using our logs. Where does Anthropic suggest we begin?**

Start by measuring yourself. In "Seven security projects for defenders to start now" (December 2026), Anthropic's Michael Moore recommends picking the 10 questions you would need answered in the first hour of an incident and timing how long each takes today. His examples include what an identity touched in the last 30 days and which hosts talked to a given address. This is the first step of the project he calls building observability that agents can use. Anthropic's previous post advised collecting logs centrally, keeping them well beyond 90 days, and giving agents read-only access. The longer project is making that data complete and accessible.